A hospitality group's Claude Enterprise owner has two requests on his desk. Six developers maintain plugins in version control with a CI/CD pipeline, and the marketing team has built a one-off tool as a ZIP file.

Plugin marketplaces, which distribute plugins on Team and Enterprise plans, can be filled by repository sync or by manual upload. GitHub or GitLab sync (GitLab is in beta) is recommended when plugins are maintained in version control with CI/CD, when multiple developers collaborate, or when updates should propagate automatically. That describes the developers.

Manual upload is recommended for quick prototyping or one-off tools, plugins built by non-engineering teams, environments without GitHub or GitLab access, and testing a plugin before adding it to a synced repository. That describes marketing. Both approaches can run in parallel, so he can keep a synced marketplace for core plugins and a separate manual one.